Commission plans and comments each have a pair of tools in one real estate plugin for Claude. Commenting is listed as `add_transaction_comment` for transactions and `add_transaction_task_comment` for transaction tasks. On the commission side, applying a plan is `apply_commission_plan` and assigning a plan to a user is `assign_commission_plan_to_user`. Both pairs come from the claude.com marketplace listing for BoldTrail BackOffice.